`code_execution_20250825` and the versions after it give Claude's code execution tool a wider set of capabilities than the legacy `code_execution_20250522` had. The legacy tool was limited to Python, whereas the current versions offer Bash commands and file operations inside the sandboxed container. Nothing is taken away in the move: existing Python code execution continues to work exactly as before. The response blocks do differ between the two generations, so an application on the Claude API that parses them programmatically should be reviewed.